**Q: I'm thinking about connecting a health app to Claude. Does Anthropic have anything separate that covers this, or is it all in the main Privacy Policy?**

There is a separate document called the Consumer Health Data Privacy Policy. Anthropic added a link to this new policy in its main Privacy Policy effective January 12, 2026. It applies when two conditions are both met: the user is in a US state that has consumer health data laws, and the user chooses to integrate third-party health applications with Claude. If that describes you, follow the link from the Privacy Policy and read the Consumer Health Data Privacy Policy before you connect the app.